**Rubric lock-in for a model judge**

Rubric lock-in is the moment when the grading criteria handed to a model judge (an LLM that scores outputs) become final for an eval of a Claude app. One step always precedes it: the person who will depend on the eval looks at examples that the judge has already graded. The review matters because LLM graders, though usually reasonable, can be gamed or drawn to surface features, and the graded examples show what the judge actually rewards.